A city's service-request desk turns residents' reports into structured JSON tickets through a tool loop, streaming the progress to a clerk's screen. Since backup models were added, a few runs die midway and a few tickets won't parse.

Both symptoms are known limits of streaming with `fallbacks`, the field behind server-side fallback (beta, Claude API, header `server-side-fallback-2026-07-01`).

The tool runner works with `fallbacks` when the request isn't streamed, but a stream can fail after a fallback. Running the tool loop without streaming avoids that.

The parsing errors come from structured outputs. If a refusal happens partway through a stream, unfinished JSON can appear ahead of the `fallback` block. Joining all the text then yields invalid JSON, so the desk's code should parse the last `text` block only.